**Comparing the two `s3:PutObject` statements in the EFS review policy. What's shared and what differs?**

Encryption is shared. In an Enterprise Frontier Safeguards (EFS) customer-held Amazon S3 bucket, every write by the review role under `review-cases/*`, `review-summaries/*` or `review-notices/*` must use SSE-KMS (`aws:kms`) and name the stack's KMS key by ARN.

The difference is `If-None-Match`, the header that makes S3 refuse a write onto a name that is taken. `ReviewCreatesSummariesAndNotices`, which covers summaries and notices, requires it:

```yaml
"Null":
  s3:if-none-match: "false"
```

`ReviewWritesCasesNamingTheKey`, which covers review cases, has no such condition. Neither statement applies to a session with source identity `anthropic-efs-review-removal`.